**Q: I keep the books for a small firm. Which commands in Anthropic's Small Business plugin are gated on having accounting software connected?**

Four commands list a ledger as their gate to start. A ledger means any of MYOB, NetSuite, QuickBooks, Xero or Zoho Books, with none ranked above another.

- `/close-month` needs only the ledger.
- `/pay-the-bills` needs the ledger plus Mail, which is Gmail or Microsoft 365.
- `/plan-payroll` needs the ledger and uses Gusto or QuickBooks Payroll for the timesheet leg.
- `/tax-prep` needs the ledger, and its tax math runs only for a US business.